**IAM permissions for Claude Models on Google Cloud (Anthropic managed)**

"IAM permissions for Claude Models on Google Cloud (Anthropic managed)" is the reference dedicated to access control for the offering in which Anthropic operates the Claude API through your Google Cloud project. It covers three subjects: permissions, roles, and audit log types. The IAM roles that grant access to this offering are `roles/claude.admin`, `roles/claude.user`, and `roles/claude.viewer`. Access to the Google managed offering is granted separately, through Agent Platform IAM roles.